Four block types can make up the `content` of an entry in a remote session transcript from the Claude Compliance API: `text`, `tool_use`, `tool_result` and `control`. They form a discriminated union, so every block belongs to one of those four variants. In the reference for the "Retrieve remote session messages" endpoint, the object describing one such transcript entry is named `MessageListResponse`.